**Self-check: CMEK questions with answers**

Customer-managed encryption keys are abbreviated CMEK below. Try each question before reading its answer.

**1. Name the three key services in which a CMEK key can be created, and say what Anthropic does with the key.**

AWS KMS, Google Cloud KMS, and Azure Key Vault, in each case the customer's own. Anthropic uses the key to encrypt certain data at rest.

**2. A team runs Claude Models on Google Cloud (Anthropic managed). Which service holds its key?**

Google Cloud KMS. That product uses Google Cloud KMS keys.

**3. A company keeps all of its keys in Google Cloud KMS and uses Claude Enterprise. Must it adopt another cloud's key service for CMEK?**

No. Google Cloud KMS can hold the key for Claude Enterprise and for Claude Platform, in addition to Claude Models on Google Cloud (Anthropic managed).

**4. An engineer learned how CMEK behaves on Claude Platform and says that Claude Enterprise will be identical if the key service is the same. What is wrong with the reasoning?**

The product in use, and not the choice of key service, is what settles the scope. It decides what the customer's key encrypts, what stays under Anthropic's key, and which features are turned off or changed. Coverage has to be looked up for Claude Enterprise itself.

**5. An eligible organization decides that it wants CMEK. Whom does it approach?**

Its Anthropic account team. The feature is optional, and contacting that team is how an eligible organization turns it on.